# Worked example: declaring a coordinator with an advisor

Suppose a team wants one Claude Managed Agents agent to split a research job among specialists. In a multi-agent session, a single coordinator delegates to a roster of agents, and each runs in its own context-isolated session thread. The roster is declared on the coordinator agent:

```
multiagent:{type:"coordinator", agents:[
  {type:"agent", id},
  {type:"agent", id, version},
  {type:"self"},
  {type:"advisor", model:"<model id>"}
]}
```

The first entry takes the sub-agent's latest version at create time. The second pins a version. The third lets the coordinator spawn copies of itself. The roster is snapshotted when the coordinator is created or updated, so if the team later revises the first specialist, it must update the coordinator to pick up the newer version.

The last entry adds an advisor, a model that the primary thread consults mid-turn for strategic guidance such as planning, getting unstuck or reviewing before finishing. A roster allows at most one, and it may be the only entry. It must be at least as capable as the agent's own model, or the request returns a 400. It is not a roster agent: the coordinator can't message it and roster agents can't consult it. Each consultation is a short-lived `anthropic.advisor` thread billed at the advisor model's rates, and a failed consultation never fails the turn.

The specialists share the sandbox, the filesystem and the vault credentials, but not tools, MCP or context. MCP servers are agent-scoped, while vault credentials are session-scoped and apply to every thread. If two specialists use different MCP servers, the session needs a credential for each. This arrangement suits parallelization, specialization and escalation.